**Q: My understanding is that the tres-cost-basis skill in the TRES Finance plugin only reports numbers and can't change anything. Is that right?**

A: No, it both reads and changes things. On the viewing side, the tres-cost-basis skill can check the status of the cost basis calculation, show the current strategy, review financial issues, display cost basis results per asset and export cost basis reports. It also covers operations that alter the setup in TRES Finance: changing the strategy, triggering a recalculation, managing reevaluations and impairments, setting fiat prices in bulk and configuring spec-ID lot disposal rules. For a strategy change, the skill tells Claude always to confirm with the user first, because the change affects all future calculations and requires a recalculation.